**A tool call that needs an answer from the user**

Marco is building a desktop assistant that connects to MCP (Model Context Protocol) servers. A booking tool sometimes needs a detail the user never gave, and he wants to know the order of messages.

The MCP 2026-07-28 specification handles this with Multi Round-Trip Requests (MRTR):

1. The client sends `tools/call` with id 1.
2. The server replies with an `InputRequiredResult`, carrying for example an `ElicitRequest` (a question for the user) and a `requestState` string. This reply terminates the initial request.
3. The client prompts the user and collects the responses.
4. The client retries `tools/call` with id 2, including `inputResponses` and the `requestState`.
5. The server reconstitutes its state, completes execution and returns the `CallToolResult`.

Marco can reuse this sequence for `prompts/get` and `resources/read`, the other two requests that support MRTR.